Section 6, titled "Support and Warranties," of the Individual Contributor License Agreement v2.2 for Anthropic's k12-teacher-skills GitHub project addresses whether contributors must support what they submit. It says they are not expected to provide support for their Contributions, except to the extent they desire to. A contributor may provide support for free, for a fee, or not at all. In the agreement, a Contribution is an original work of authorship, including modifications or additions to an existing work, that is intentionally submitted to Anthropic, PBC for inclusion in, or documentation of, its products.